**Worked example: matching requests to the athenaPatient MCP connector's tools**

The athenahealth listing on the Claude marketplace, marked beta, describes the athenaPatient MCP connector, which links Claude to a user's athenahealth medical record. Its stated purpose is to help the user better understand their health information. The connector provides 13 tools, and every name starts with `get_patient_`.

Consider a patient who has linked their record and tries the three kinds of request that the listing suggests. Reading the tool names shows which parts of the record correspond to each subject.

1. The patient asks Claude to explain a lab result. The tool named for this subject is `get_patient_lab_results`.
2. Next comes a request to review what happened at a recent visit. Two names refer to encounters: `get_patient_encounters` and `get_patient_encounter_notes`.
3. Finally, the patient asks for a chart of blood pressure and heart rate. Both are vitals, the subject of `get_patient_vitals_observations`. Charts of lab values are also among the listed uses.

Those four tools are only part of the set. The other nine are:

- `get_patient_allergies_and_intolerances`
- `get_patient_care_plan`
- `get_patient_current_health_conditions`
- `get_patient_current_medications`
- `get_patient_diagnostic_reports`
- `get_patient_goals`
- `get_patient_info`
- `get_patient_procedures`
- `get_patient_vaccinations`

Two of these nine carry the word `current` in their names: the tool for health conditions and the tool for medications. If the patient went on to ask for a diagnosis, the request would fall outside the described role, since the listing says Claude doesn't diagnose conditions or make clinical decisions with this connector.